`ValidationException` is the error Amazon Bedrock can return when you test a model after setting an account's retention mode to `none` for zero data retention (ZDR). If the exception is about the retention mode, put the earlier mode back and contact your Anthropic account team. The rollback depends on having noted that mode beforehand. On `bedrock-runtime`, this command shows it:

```bash
aws bedrock get-account-data-retention --region us-east-1
```

The models you test this way are the ones the `bedrock-mantle` allowed-modes check didn't find.